A subtitle-timing product for film distributors reads a note from Anthropic granting more time on one Claude model, and the developer marks the whole workspace migration as postponed. The product also calls a second model.

The extension is narrower than that. For a vendor whose end customers (its clients) apply to Anthropic for zero data retention (ZDR) on Covered Models, traffic has to be separated into a ZDR workspace for approved customers and a 30-day-retention workspace for the rest. A later date for a specific model moves the separation deadline for that model's traffic only. To use that model with ZDR ahead of the date, the vendor accepts the Platform Zero Data Retention terms. If the second model is one those terms cover, its traffic must be separated before acceptance, since accepting turns on ZDR access in every workspace without 30-day retention.